**Do I need to store a last-used timestamp for each Claude message thread so I can tell when it has expired?**

You can skip that bookkeeping. Message threads, a Messages API beta that uses the `message-threads-2026-08-12` header, are best-effort. Five minutes after the last stored response is the expected lifetime, but a thread may end sooner or last longer, so a clock on your side can't say whether it still exists. Let the request answer the question. Send the continue request with `previous_message_id` set to the latest response `id`. If the API returns a 404 with the code `thread_not_found`, replay: send the full conversation with `system` and `tools` in a new create request, then carry on from that response's `id`.